A kitchen display at a catering school's staff room should greet the five newest colleagues. The developer's Python loop prints the entire Claude Enterprise (claude.ai) membership instead:

```python
for user in client.organization.users.list(limit=5):
    print(user.email)
```

Here `client` is `anthropic.Anthropic()`. In the SDK, iterating over an Admin API list fetches further pages automatically, so `limit` controls the size of each page and not how many results arrive in total. To get five, the loop has to stop itself after the fifth member.

The `ant` CLI treats its option differently depending on the list. For member and invite lists, `--limit` is the total number of results, so `--limit 5` gives the developer what he expected. For group and role lists, `--limit` is the page size.